One person maintains the whole codebase of a community theater's fundraising tool, which makes donor slide decks with Claude. She has no wish to track release identifiers for the slide-building capability; she wants each call to use the newest one that has been published.

That capability is the PowerPoint Agent Skill, an Anthropic-managed Skill requested through `container.skills` in the Claude Messages API. Its entry has a `version` field, and the value `"latest"` selects the most recently published version of the Skill:

```python
container={
    "skills": [{"type": "anthropic", "skill_id": "pptx", "version": "latest"}]
},
tools=[{"type": "code_execution_20260521", "name": "code_execution"}],
```

These are arguments to `client.messages.create` in the Python SDK. The `version` field concerns the Skill only. The code execution tool, which Skills require, carries its own dated version in its `type`, here `code_execution_20260521`.